**Q: My allow rule matches the command, so why did auto mode refuse it in the Claude Code GitHub Action? The command just uses `$` for a variable.**

The `$` is the reason. Claude Code 2.1.359, released January 5, 2027, changed auto mode in SDK apps and the GitHub Action. Bash commands with syntax such as `$` or `~` are now checked, and they can be refused even if an allow rule matches them. A matching rule no longer guarantees that such a command runs in auto mode there.

One exception remains: an exact rule for the whole command still skips the check. If your workflow needs that specific command, write an allow rule that matches the entire command exactly.